Three jobs are involved in publishing to Telegram from Claude through MakeBox, and each has its own component. Connecting to tg.makebox.ai is handled by Makebox Telegram. Setting up and managing the bot falls to telegram-bot-publishing. Reviewing drafts and destinations ahead of an owner-approved publication belongs to telegram-publishing-specialist. All three come together in one Claude marketplace plugin from MakeBox AI, MakeBox Telegram Bot MCP.